The `status` skill belongs to the legal-clinic plugin for law school clinics, published in Anthropic's GitHub repository anthropics/claude-for-legal. It reads a case's notes and produces a status summary for one chosen audience. The client-facing version uses plain language, the internal version is written for the supervising professor, and the court-ready version uses a formal caption format that follows local rules. Its description sums up the approach as "Same facts, different framing and depth."